Saying no to a feature request can still help the customer reach their goal. One prewritten reply does this by recognizing the value of the requested capability, stating that it is not planned for the near term, and naming the main reason honestly, such as a narrow use case or a conflict with architecture direction. It lists alternative approaches or workarounds, confirms the request was recorded in the feedback system, and closes with "Would any of these alternatives work for your team?" That reply is a template in the `/draft-response` skill of the customer-support plugin in Anthropic's knowledge-work-plugins repository.